A camera-rental house wraps every request from its Claude agent in one generic handler, and the handler's cleanup step always posts something back, even if only the word "refused". That pattern is wrong for denied calls in Claude Managed Agents.

The reservation function is a custom tool, one that the rental house's own application executes. Each call arrives as an `agent.custom_tool_use` event with an `evaluated_permission`. When a call is denied, the client does two things less than usual: it does not execute the tool, and it does not send a `user.custom_tool_result` for that call.

The fix is to move the result out of the cleanup step. The handler runs the tool and sends a result in only two cases: the permission is `allow`, or it is `ask` and the client approved the call with a `user.tool_confirmation`.